A developer on a mobile game team keeps mistyping long commands such as `ant beta:sessions:events stream` and wants the Tab key to finish them. In PowerShell, her attempt at the setup command does not work, because the argument beginning with `@` disappears.

Anthropic's `ant` CLI, which exposes Claude API resources as shell subcommands, provides shell completion through `ant '@completion' {zsh|bash|fish|pwsh}`. The last argument names the shell: zsh, bash, fish, or `pwsh` for PowerShell. For her shell, the command is:

```sh
ant '@completion' pwsh
```

The single quotes are the part she left out. Without them, PowerShell treats `@completion` as a variable and drops it, so `ant` never receives that argument. Her teammates on other shells keep the same quoted form and change the final word, for example `ant '@completion' zsh`.